After you sign in to the `ant` CLI under a separate profile, such as an admin one for managing OpenTelemetry destinations on the Claude API, other work can pick up that identity. The reason is that a sign-in with `--profile` changes the active profile, which applies to any `ant` command or SDK client that names no profile. The exception is when `ANTHROPIC_API_KEY` is set. To restore the earlier state, find the previous profile's name in the sign-in output and pass it to `ant profile activate`.